Three tools for orders, two for refunds and one for transactions appear together in a Claude marketplace connector for PayPal. The order tools are named `create_order`, `get_order` and `pay_order`. Refunds are served by `create_refund` and `get_refund`, and transactions by `list_transaction`. The connector listing them is the PayPal MCP server, which uses the Model Context Protocol to let AI agents interact with PayPal.